**I've been handed a ticket: "get us off `read:compliance_org_settings`" in the Claude Compliance API. Where's the edit button for a key's scopes, and what order should I work in?**

There is no edit option, because a Compliance Access Key's scopes are immutable after creation. Moving off the retired scope means replacing the key, in this order:

1. Create a new Compliance Access Key with `read:compliance_org_data` selected.
2. Update your integration to use the new key.
3. Delete the old key.

Look at each key's scopes before you start. Any key that already carries `read:compliance_org_data` is unaffected by the retirement and can stay as it is.